`speed: "fast"` returns an error when the model is Opus 4.7 or Opus 4.8. The setting is the key in a Managed Agents (beta) `model` config object that asks for fast mode, and fast mode has been removed from both of those models. In Managed Agents the setting works on Claude Opus 5.5 (Claude API and Claude Models on Google Cloud (Anthropic managed)) and on Claude Opus 5 (Claude API only).